**`respx` and `httpx2.MockTransport` in Anthropic SDK for Python tests**

`respx` and `httpx2.MockTransport` are the two ways of mocking HTTP that the CLAUDE.md contributor guide of the Anthropic SDK for Python (anthropics/anthropic-sdk-python) names for tests. The guide wants tests to go through the public API, with HTTP mocked by one of these two. The test then asserts on the wire request, meaning the HTTP request the SDK sends, and on its headers. The v1 line of the SDK is built on `httpx2`.

```text
respx
httpx2.MockTransport
```